**I put together a fleet summary every week and my boss always has questions about the numbers. Could Claude with the Samsara MCP plugin handle any of that?**

It covers both parts. Samsara MCP, a Claude marketplace plugin that links Claude to your Samsara account, can get you weekly reports in five areas: safety, compliance, dispatch, maintenance and fuel. Once a report is in front of you, you can ask Claude follow-up questions on any number in it. If your boss wonders about a fuel figure or a maintenance total, for example, you can put that question to Claude, which works from your live Samsara data.